**Capping Claude Opus 5.5 without touching Claude Opus 5.6**

*We'd like to nudge a team toward Claude Opus 5.6 by lowering their workspace limit on Claude Opus 5.5. The entry is labeled "Claude Opus 5.5", so it only affects that model, right?*

The label is misleading here. A workspace update in the Rate Limits API targets a whole rate limit group, and a group can cover models that its `display_name` leaves out. In Anthropic's example response, the Claude Opus 5.5 group lists both:

```json
"models": ["claude-opus-5-5", "claude-opus-5-6"]
```

Lowering that group's limit therefore lowers it for Claude Opus 5.6 as well. Read the `models` array before sending an update. The call requires Admin API credentials and is not available on Claude Platform on AWS.